An automation developer notices two identically named entries after his provisioning script retried a call that had timed out. The entries are Claude Tag Bundles, which can hold Plugins, repositories, credentials and domains for Claude. In Anthropic's beta API, two Bundles may share a `display_name`, so sending Create Bundle a second time produces a second Bundle. The safe pattern after a timeout or a 5xx error is to wait briefly, list the Bundles to see whether the first attempt succeeded, and only then send the request again:

```
GET /v1/organizations/claude_tag/bundles
POST /v1/organizations/claude_tag/bundles
```

The list is ordered newest first by `created_at`, which makes a just-created Bundle easy to spot.